A migration checklist for a Claude API application should include a search for requests whose last message has the role `assistant`. Those requests use a prefill, text that the model continues. They need an alternative approach, for example a system prompt that asks for a direct answer, before the application leaves Claude Opus 4.5 (deprecated on Anthropic-operated platforms) or Claude Sonnet 4.5 (retired on Anthropic-operated platforms). The reason is that neither model's recommended replacement supports prefilling. A system prompt instruction doesn't guarantee how the response starts, so the code should check the text.